**Attaching a session file with a gcloud access token**

A token printed by `gcloud` can authorize the request that adds an uploaded file to a Managed Agents session:

```bash
-H "Authorization: Bearer $(gcloud auth application-default print-access-token)" \
```

The workspace ID sits in the URL path of this request:

```
https://claude.googleapis.com/v1/projects/$ANTHROPIC_GOOGLE_CLOUD_PROJECT/locations/global/workspaces/$ANTHROPIC_GOOGLE_CLOUD_WORKSPACE_ID/invoke/v1/sessions/$SESSION_ID/resources
```

As in the api.anthropic.com example, the call sends `anthropic-version: 2026-10-21`, `anthropic-beta: managed-agents-2026-04-01` and a JSON body with `file_id`, `type` and `mount_path`. This form of the call is the beta Add Session Resource endpoint on Google Cloud (Anthropic managed).